**Checkpoint Recovery (Claude Code slash command pattern)**

"Checkpoint Recovery" appears in advanced-workflows.md, a reference of the plugin-dev plugin's command-development skill. It divides a multi-stage slash command into checkpoints; its example has three: validation, build and deploy. After each step's script runs through `` !`...` `` bash execution, the command appends a line naming that checkpoint to a log file.

```markdown
## Checkpoint 2: Build
!`build.sh`
echo "checkpoint:build" >> .claude/deployment-checkpoints.log
```

If any step fails, the user resumes with `/deployment-resume [last-successful-checkpoint]`.